**`cmek_preserve` showed up among our Access Transparency events. Does that prove a person at Anthropic read something?**

It doesn't prove that. `cmek_preserve` is a preservation record (CMEK stands for customer-managed encryption key), and it is the single Access Transparency event that Anthropic's automated processing can initiate. When automated processing starts a preservation, this event is generated. The event that marks a human view of your covered content by Anthropic personnel is `anthropic_access`. Model serving, safety classifiers and abuse-detection pipelines handle your content during normal operation and generate no `anthropic_access` events, so look for that type in your Compliance API Activity Feed when you want to know about human access.